A chess-tournament follower has Claude watch live boards in a browser. The developer filters requests with Playwright's `context.route` and assumes that this covers everything the pages send.

For drivers of the beta browser toolset in the Anthropic Python and TypeScript SDKs, such a request hook misses WebSocket handshakes, service-worker requests and redirect hops. The driver should block service workers, and check handshakes and redirect hops with a hook that does see them.

One conversion comes first. Anthropic's example URL check, `is_allowed()` (TypeScript: `isAllowed()`), accepts only `about:blank` and listed hosts over `http` or `https`, so it refuses `ws://` and `wss://` even on an approved host. Rewrite the scheme before checking:

```python
def as_http(url: str) -> str:
    if url.startswith("wss://"):
        return "https://" + url[len("wss://"):]
    if url.startswith("ws://"):
        return "http://" + url[len("ws://"):]
    return url
```

The socket hook then calls `is_allowed(as_http(url))`.